**Quick check: in the finance plugin's audit-support skill, fixed assets have the same key assertions as inventory plus one more, correct?**

Correct. The audit-support skill, part of Anthropic's finance plugin, lists existence, valuation and completeness as the key assertions for inventory. For fixed assets it lists those same three and adds rights, for a total of four: existence, valuation, completeness and rights. Both rows come from the skill's table of relevant assertions by account type, which supports the scoping step of a SOX 404 assessment of internal controls over financial reporting.